**Does the Legacy ZDR exception carry over to HIPAA?**

*I read that self-hosted Claude Managed Agents has an exception for Legacy ZDR, so I guessed HIPAA has a matching one for self-hosted memory stores. Right?*

That guess is wrong. The exception concerns zero data retention (ZDR) only: Managed Agents is not ZDR eligible, except for self-hosted Managed Agents under Legacy ZDR. For HIPAA the status is simply not eligible, and it applies to all Managed Agents sub-features. Memory stores in self-hosted sandboxes, currently in beta, are one of those sub-features.

Both the ZDR status and the HIPAA status cover the same three endpoints:

* `/v1/agents`
* `/v1/sessions`
* `/v1/environments`